**Agent Skill: definition and calling surface**

An Agent Skill bundles instructions and files for one kind of task, and Claude loads it when it is relevant. On the Claude Messages API, a request that uses skills is made with `client.messages.create(...)` and carries no beta header. It enables them through the `container` parameter together with the code execution tool. This surface is distinct from Managed Agents, so `client.beta.agents`, `sessions` and `environments` are not involved.